# Design note: metering agent usage at a model gateway

**Context.** Our self-hosted Claude Managed Agents server uses `inference.provider: gateway` with `format: anthropic-messages`, so model calls pass through our own gateway. We want usage totals by agent and by person.

**Rejected option: `inference.metadata.user_id`.** This setting holds one identifier that goes out as `metadata.user_id` on every model call, so it can't separate one person from another. Left unset, it is the label `cma-server`. The field can't be disabled, and a rejection by the provider or a proxy fails every model call, so our gateway must accept it.

**Decision: headers with sources.** A value in `inference.headers` written as `{ from: <source> }` identifies the call or its session. The header names are ours.

```yaml
inference:
  headers:
    x-session: { from: session_id }
    x-agent: { from: agent_id }
    x-environment: { from: environment_id }
    x-subject: { from: creator_subject }
    x-issuer: { from: creator_issuer }
```

Subagent calls carry the ID of the session's agent under `agent_id`. For people, `creator_subject` is the session creator's single sign-on subject, and `creator_issuer` is the `issuer_url` of that creator's identity provider. Sessions made with the server API key appear with subject `server` and issuer `cma`.

**Gateway rules.** The two creator headers feed metering only and never an access decision. The gateway strips both before forwarding, since a subject can be an email address. The server leaves them out of calls to an inference provider's own hostname.

**Earlier thinking.** `inference.thinking_binding` defaults to `false` with `gateway`, and while it is off, models that omit thinking text by default lose earlier reasoning without an error. We will turn it on once the gateway forwards the `thinking.block_binding` field and the `thinking-binding-controls-2026-08-01` beta.